A mobile team lead named Kwame has a login rewrite ready to merge. He has been rereading the diff by hand looking for security holes, and he doesn't want to examine the entire repository just to check one branch.

Claude Code's Claude Security plugin can scan either a whole repository or only a set of changes. A change scan can target a branch's diff, a pull request's diff, or a single commit, and it requires Git. Kwame commits the edits he wants scanned, stashes the rest with `git stash -u`, and enters this at the Claude Code prompt:

```text
/claude-security scan my branch
```

After the report arrives, he chooses the findings worth fixing, and the plugin turns them into patches. The plugin doesn't apply those patches: Kwame reviews each one and applies it himself.